Claude on Amazon Bedrock lets developers build with Claude models through AWS's own service. Anthropic says this option suits customers that want AWS as their data processor or that want inference kept in a supported geography. It also includes select models in AWS GovCloud (US). It is one of several ways to build with Claude and AWS.